**More headroom for design work through shared limits**

Much more room to create for most people, and less frequent run-ins with limits for those who reach them: these were the two effects that Anthropic expected from a change in how usage is counted. Under the change, design work falls under the same usage limits as everything else a person does with Claude, Claude Code included. The product brought under those shared limits is Claude Design.